**Priya's first morning on a Claude Platform team**

Priya joins a company as an organization developer on Claude Platform. Her team's API work lives in a workspace named "Search". A workspace is a subdivision of the organization with its own members, keys and limits.

Her organization role doesn't give her access to Search, because organization users and developers must be added to workspaces by an admin. Creating a workspace of her own isn't an option either, since only organization admins can do that. She asks Tom, an organization admin, for access.

Tom opens the Members page in the Claude Console (`platform.claude.com/settings/members`) and clicks **Add to workspace**. He picks Search as the workspace, Priya as the organization member and Workspace Developer as the workspace role, and confirms with a second click on **Add to workspace**.

To reach Search, Priya opens a page that belongs to a workspace. She uses Files (`platform.claude.com/files`) and chooses Search in the sidebar's workspace picker.

Next she needs a key. Her workspace role allows two key types in Search: a personal key or a legacy workspace key. A Workspace Limited Developer or a Workspace Admin would have the same two choices. The Claude Code workspace works differently: Claude Code mints a per-user key there at sign-in, and nobody creates keys in it manually from the Console.

That afternoon Priya wonders whether a promotion to Workspace Admin would let her create a service account key. Tom explains that the workspace role isn't what decides this. Service account keys, keys for the default workspace and keys scoped to the organization all depend on a member's organization role.